**How do I upload a file to Claude that expires after a day, in Java?**

Add `expiresInSeconds` to the upload builder and give it a long value. One day is 86,400 seconds, written `86400L`. With the Anthropic Java SDK (2.56.0 or later) and the Files API under `client.files()`, no beta header is involved:

```java
import com.anthropic.models.files.FileMetadata;
import com.anthropic.models.files.FileUploadParams;
import java.nio.file.Paths;

FileMetadata temporary = client.files().upload(
    FileUploadParams.builder()
        .file(Paths.get("/path/to/doc.pdf"))
        .expiresInSeconds(86400L)
        .build());
```

The seconds are counted from the moment of upload. Any whole number from 3,600 (1 hour) to 7,776,000 (90 days) is allowed, and the value you pick cannot be altered afterwards.